The REST API + Meeting SDK pattern in the partner-built Zoom plugin (anthropics/knowledge-work-plugins) has a user-initiated runtime flow of three steps. First, the app calls `GET /meetings/{meetingId}` to obtain the meeting number and password, and generates an SDK signature, which is a JWT. Second, it calls `ZoomMtg.init()` and `join()`, and the user enters the meeting in the browser. Third, it registers `ZoomMtg.inMeetingServiceListener()` handlers, and these receive events only for that specific meeting.